When a Claude Enterprise organization lists the members of an RBAC Group through the Claude API and names no page size, the page size is 20 items. Any size from 1 to 1000 can be requested instead. The largest allowed page looks like this:

```
GET /v1/organizations/rbac_groups/{rbac_group_id}/members?limit=1000
```

The setting is the optional `limit` query parameter of List RBAC Group Members, an endpoint that is unavailable outside Claude Enterprise.